**UX guidelines: presenting live Claude agent activity to end users**

These guidelines cover a streaming interface on the Claude API that uses Claude Sonnet 5.6 with thinking `display: "updates"` and the `thinking-display-updates-2026-08-18` beta. A progress update is a note that Claude writes in a `thinking` block before a tool call.

**Design for two kinds of commentary.** Claude Sonnet 5.6, like Claude Opus 5.6 and Claude Sonnet 5.5, sends notes longer than a sentence or two as progress updates and leaves shorter remarks as `text`. Give both a place on screen.

**Wait for text before drawing a row.** A streamed update opens with its `thinking` and `signature` fields empty. Content comes in `thinking_delta` events, and a `signature_delta` arrives before the tool call's block opens. Create the row when a delta first has text.

**Tolerate silence.** A gap of several seconds ahead of an update is normal and deserves no error state.

**Keep copyable content out of the status area.** Update text summarizes Claude's note, so it is unsuitable for code or other exact wording. When users need such text mid-turn, provide Claude with a tool that sends the user a message and render that message faithfully.

**Offer a way to continue.** A response may stop on `stop_sequence`, `max_tokens` or `model_context_window_exceeded` soon after a tool call or result, and its closing block may be an update standing in for unfinished work. Resumable Messages, when on, removes that block. A Continue button should resend the assistant message unchanged, followed by a `user` message that answers each `tool_use` block with a `tool_result`.